**Last-administrator safeguards on the tenant administrator list**

The tenant administrator list in Claude for Government has two safeguards against removing its final members. First, the last remaining tenant administrator can't be removed, which protects the tenant from losing all administrative access. Second, once single sign-on is connected, the last tenant administrator whose address is at a verified domain can't be removed either.